**Reviewing a teammate's GKE setup script for self-hosted Claude Managed Agents. It enables the add-on, skips ahead if it's already on, and uses whatever Helm is installed. Problems?**

Two. Enabling the Agent Sandbox add-on is right, and the command is:

```bash
gcloud beta container clusters update <cluster> --enable-agent-sandbox
```

Skipping ahead is the first problem. When the add-on was already on, someone has to check whether a migration is needed, and that applies even to a cluster with no sandboxes.

The unpinned Helm is the second. On GKE 1.36.3-gke.1767000 or later, avoid Helm 4.0.0 through 4.1.0. The sandbox chart installs with those versions, so the script looks successful, but the chart can refuse a later `helm upgrade`.